# Questions and answers: adding a GitHub trigger to an existing Claude Code scheduled task

*I have a nightly review saved as a cloud scheduled task. Can it also react to pull requests?*

Yes. Cloud scheduled tasks in Claude Code (formerly routines, in research preview) can combine triggers, and a GitHub trigger starts the task on repository events. You can add one in the CLI or on the web.

*What do I type in the CLI?*

Use `/schedule` and describe the trigger, naming the existing task and the repository:

```text
/schedule add a GitHub trigger to my nightly review for pull requests opened in acme/webapp
```

You need Claude Code v2.1.225 or later, and you must install the Claude GitHub App from https://github.com/apps/claude beforehand.

*How can I tell that the CLI request worked?*

When Claude adds the trigger, its reply contains a link to the task that the trigger fires.

*Where is the setting on the web?*

Click the task at claude.ai/code/routines and pick **Edit** from the menu beside its name. In the **Edit scheduled task** dialog, find the **Trigger** row, click **+**, and select **GitHub event**. You then choose an event, change the repository if it isn't the right one, and optionally add filters. The trigger applies when you click **Save changes**.

*Does the web route avoid the app installation?*

No. The Claude GitHub App has to be on the subscribed repository in either case. The difference is that the web UI prompts you to install it when it's missing.

*Doesn't `/web-setup` cover that?*

It doesn't. Running `/web-setup` in the CLI gives repository access for cloning, and it leaves the app uninstalled and webhook delivery not enabled.